**Am I right that the Zoom plugin's Scribe batch example points at a whole S3 prefix, for both the audio and the transcripts?**

That's right. In the batch submit example of the partner-built Zoom plugin for Claude (anthropics/knowledge-work-plugins), the `input` object uses `"mode": "PREFIX"` with `"source": "S3"`, and the `output` object uses `"destination": "S3"` with `"layout": "PREFIX"`. Each has a `uri` naming an S3 prefix. With the `auth` blocks omitted, the two objects read:

```json
"input": {
  "mode": "PREFIX",
  "source": "S3",
  "uri": "s3://example-bucket/audio/"
},
"output": {
  "destination": "S3",
  "uri": "s3://example-bucket/transcripts/",
  "layout": "PREFIX"
}
```

Note that the key names differ by side: `mode` and `source` on input, `layout` and `destination` on output. The bucket name `example-bucket` is a placeholder.